An IT administrator runs an internal gateway and wants developers' Claude traffic to pass through it. He told the team to set `ANTHROPIC_BASE_URL` to the gateway's address. The developers who work in Claude Desktop's Code tab, signed in with their Claude accounts, report that nothing changed for sessions on their own computers.

`ANTHROPIC_BASE_URL` is one of the variables that Claude Desktop sets itself. When you're signed in with a Claude account, a local session gets Anthropic's API host as its value. Putting the gateway address in a settings file doesn't help either, because Claude Code ignores a settings-file value for that variable in a local session.

The feature that fits is Desktop's third-party inference configuration. To use a gateway with Desktop, the administrator sets that up instead of asking developers to set the variable.